**Questions and answers on the Code w/ Claude 2026 session "The expanding toolkit"**

*What kind of agent was the session meant to demonstrate?*
According to its description, the session would demonstrate how several model capabilities compose into agents that finish work instead of just starting it. The contrast is between an agent that begins a task and one that carries it to completion.

*Which capabilities are being combined?*
Computer use, writing and running code, context management and reliable tool use are the ones listed by name. The description adds "and more," which leaves the list open.

*What had changed about these capabilities?*
The description says that they used to require heavy scaffolding, that is, substantial supporting machinery built around the model, and that they had moved into the model itself. It dates the change to "the last year," counted back from the 2026 session.

*Did the session compare older and newer models?*
It was billed as showing what changed between model generations, alongside a walk through the capabilities themselves. No specific model versions are named in the description.

*Where was it presented, and can it still be watched?*
"The expanding toolkit" was part of Code w/ Claude 2026, the Code with Claude event run by Anthropic. A recording is available through the session's page on claude.com, under a link labeled "Watch recording."